A studio making a museum scavenger-hunt game has some projects on AWS and others on Google Cloud. Before promising live-typing hints in both, the tech lead checks where Claude Managed Agents offers them and on what terms.

The feature is event deltas, which preview an agent's reply while the model is still generating it. It is in beta and uses the header `managed-agents-2026-04-01`. Four platforms offer it, all in beta:

- Claude API
- Amazon Bedrock
- Claude Platform on AWS
- Claude Models on Google Cloud (Anthropic managed)

On data handling, the feature is not eligible for ZDR (zero data retention), with one exception: self-hosted Managed Agents under Legacy ZDR. Sessions are stateful resources, and their transcripts persist until you delete them, so finished game sessions remain stored until the studio removes them.